`message.Accumulate(stream.Current())` returns an error, and that return value is the first of two error checks when the Claude API Go SDK assembles a streamed message. It is tested on every iteration of the `for stream.Next()` loop. The second check is `stream.Err()`, called once the loop has finished.

```go
for stream.Next() {
    if err := message.Accumulate(stream.Current()); err != nil { log.Fatal(err) }
}
if err := stream.Err(); err != nil { log.Fatal(err) }
```

In this code `message` starts as `anthropic.Message{}` and `stream` comes from `client.Messages.NewStreaming`.